A workflow in which Claude pulls up the details of a production error, reads what a ticket requires, and tells the team once the work is finished touches three outside services. Claude Code handles this by connecting one Model Context Protocol (MCP) server per need: Sentry for the error, Jira for the ticket, and Slack for the notification, plus custom servers for any tools and processes particular to the team. Combining multiple MCP servers this way adapts Claude Code to different development environments.